# Code review: a Bash guard for a Python Claude Agent SDK agent

The pull request added a line to CLAUDE.md telling the agent never to run `rm -rf`, then replaced it with this code after a first round of comments:

```python
from claude_agent_sdk import ClaudeAgentOptions, HookMatcher


async def audit_bash(input_data, tool_use_id, context):
    command = input_data.get("tool_input", {}).get("command", "")
    if "rm -rf" in command:
        return {
            "hookSpecificOutput": {
                "hookEventName": "PreToolUse",
                "permissionDecision": "deny",
                "permissionDecisionReason": "Destructive command blocked",
            }
        }
    return {}


options = ClaudeAgentOptions(
    setting_sources=["project"],
    hooks={"PreToolUse": [HookMatcher(matcher="Bash", hooks=[audit_bash])]},
)
```

**Comment 1: the move to a hook is right.** Blocking, auditing, and transforming tool calls is deterministic logic, and hooks are the Claude Agent SDK feature for it. Callbacks in the `hooks` parameter are one way to supply that logic, and shell scripts loaded through the setting sources are the other.

**Comment 2: a callback suits this case.** The function returns a structured deny decision and runs inside the application process. Programmatic hooks, meaning callbacks passed to `query()`, are best for exactly this: structured decisions, application-specific logic, and in-process integration.

**Comment 3: keep `setting_sources=["project"]`.** The project's coding conventions still belong in CLAUDE.md, the place for conventions the agent should always follow. This option (`settingSources: ["project"]` in TypeScript) loads the file automatically.

**Comment 4: record who was blocked.** The denial leaves no trace of the agent responsible. The hook input, here `input_data`, includes `agent_id` and `agent_type`, which identify the agent that fired the hook. Logging both before the `return` would make each blocked command attributable.